**Rate limits in agent view**

Rate limits apply to the background sessions you dispatch from Claude Code's agent view, a research preview opened with `claude agents`. A background session consumes your subscription usage the same as an interactive session does. Running ten agents in parallel therefore uses quota roughly ten times as fast as running one. A background session is a full Claude Code conversation that keeps running without a terminal attached.